# Phrasebook: the MCP helpers for a Python developer abroad

You know the Anthropic Python SDK's client-side MCP helpers, which convert Model Context Protocol (MCP) types to Claude API types over a connection that you manage. Now you are reading a colleague's code in another language.

**"Where do I find them?"** At home they come with the `mcp` extra (`pip install "anthropic[mcp]"`, Python 3.10 or later) and are imported from `anthropic.lib.tools.mcp`. In C#, look for the separate `Anthropic.Mcp` package, installed with `dotnet add package Anthropic.Mcp` plus `dotnet add package ModelContextProtocol`. In Go they are the SDK's `mcp` subpackage (`go get github.com/anthropics/anthropic-sdk-go/v2/mcp`). Java ships them as the `anthropic-java-mcp` artifact, for Java 17 or later. TypeScript projects run `npm install @anthropic-ai/sdk @modelcontextprotocol/sdk`.

**"How do I say `async_mcp_tool(tool, mcp_client)`?"** Python converts one tool per call for `client.beta.messages.tool_runner()`. Elsewhere you pass the tools together: `mcp.NewBetaTools(tools, session)` in Go, `mcpTools(tools, mcpClient)` in TypeScript, `BetaMcp.mcpTools(tools, mcpClient)` in Java, `BetaMcp::tools($tools, $mcp)` in PHP, and `Anthropic::Mcp.tools(tools, mcp_client)` in Ruby. C# has no tools argument at all: `BetaMcp.ListToolsAsync(mcpClient)`.

**"And `mcp_resource_to_content(resource)`, for a content block?"** TypeScript says `mcpResourceToContent`, C# `BetaMcp.ResourceToContent`, and PHP `BetaMcp::resourceToContent`. Go says `mcp.ResourceToBlock`, Java `BetaMcp.mcpResourceContents`, and Ruby `Anthropic::Mcp.resource_to_contents`.

**"And `mcp_resource_to_file(resource)`, for a file object to upload?"** In the same order, the names are `mcpResourceToFile`, `BetaMcp.ResourceToFile`, `BetaMcp::resourceToFile`, `mcp.ResourceToFile`, `BetaMcp.mcpResourceFiles`, and `Anthropic::Mcp.resource_to_files`.

**"What about `mcp_message(message)`?"** Python's fourth helper converts a prompt message to Claude API message format. Each of these six languages has a counterpart, such as `mcp.ToMessage(message)` in Go.